Microsoft Foundry appears once among the platforms with listed beta headers for fallback credit, with no split by hosting option. Its choices are `fallback-credit-2026-07-01`, `server-side-fallback-2026-07-01`, `fallback-credit-2026-06-01` or `server-side-fallback-2026-06-01`. Model support is where hosting matters: the Azure-hosted offering lists four models and the Anthropic-hosted offering lists ten. Fallback credit is the Messages API beta that lets a retry on another Claude model redeem a refusal's token for a lower bill.